**Q:** I told Claude in the system prompt never to send a payment until the `check_fraud` tool comes back clean. That check is slow, so I run it with async tools on the Messages API. Good enough?

**A:** Not for a payment. With async tools, you answer the slow call with a `tool_result` whose `status` is `"running"` and send the outcome later. Claude keeps working while that call runs, so it can call your payment tool before the fraud check has passed. Text from another tool can also look like a clean result. For risky steps such as a deploy, refund or payment that need an approval or a check first, your own code is the main safeguard. Enforce the requirement there, and don't rely on Claude's reading of a tool result to hold the step back.